`sources.reply_mode.slack_channel` and `sources.reply_mode.slack_parent_channel` are nested attributes of the `anthropic_beta_claude_tag_slack_channel` resource, which the Anthropic Terraform provider (public beta) uses for a Slack channel set up for Claude Tag. Each exposes one read-only string named `slack_channel_id`, and its value starts with `slch_`. Under `slack_channel` the string is the channel's identifier, while under `slack_parent_channel` it is the identifier of the parent channel.